A platform architect named Ravi already operates several internal Model Context Protocol (MCP) servers, programs that connect Claude to company tools and data. His company runs a zero-trust architecture, and he wants employees to use those servers from Claude while his team decides who gets in and keeps the record of what happened.

One pattern that enterprises use is to build a desktop extension as a secure proxy. Desktop extensions are installable packages for Claude Desktop that run an MCP server locally on the user's machine. Built as a proxy, the extension stands between Claude Desktop and the internal MCP servers. This gives the enterprise complete control over access, authentication and audit logs while maintaining its zero-trust architecture. Ravi's organization owner can then upload the custom extension to the organization.